**Verification passed, but the status hasn't settled**

The operations lead at a hotel-booking service finished verifying her cloud account and expected a final confirmation. The status shows something else, and she wonders whether to start over.

On the **Linked accounts** page of Claude Platform's Verification Portal, two statuses other than **Linked** still mean that the AWS account, Google Cloud project or Azure subscription is linked. They describe a follow-up step in which Anthropic shares the organization's existing user profiles with the account.

* **In progress** means that Anthropic is still sharing those profiles. The action is to wait.
* **Taking longer than expected** means that the sharing has stalled. If the status stays that way, contact the Anthropic account team or Anthropic support.

In both cases the link already exists. She can open the account from the **Linked accounts** page to see which status applies.